The Investment Thesis section of the equity research report produced by the initiating-coverage skill, in Anthropic's anthropics/financial-services repository, runs 800-1,200 words. It rests on 3-5 key thesis pillars, and each pillar gets 200-300 words. Task 5 (Report Assembly) asks that every pillar lead with a key statistic, quantify the financial impact and include a timeline.